**Troubleshooting: the dropped-block count did not change after a preserved-thinking fix**

*Applies to:* Claude API harnesses on models with preserved thinking (for example Claude Fable 5.1 or Claude Haiku 5.5), where editing earlier history invalidates the `thinking` blocks that follow the edit.

*Symptom:* You removed one history edit, reran the replay probe (the tool that resends your test conversations and counts dropped thinking blocks), and it reports the same breaks as before.

*Likely cause:* Other edits still sit on the first-break pair, meaning the two consecutive requests between which the conversation's history first stopped matching. As long as even one edit remains there, the drop count stays where it was. The API can hide this from you, because it reports only the earliest edit: the diagnosis header gives the cause for the first failing block, and the kind reads `multiple`.

*What to do:* Leave the fix in place and run `prefix_diff.py` on the first-break pair. It prints an attribution line for each edit, for example:

```
system[0] changed at char 78
messages[2] (user) content[1] (text) removed
```

If the line you targeted is no longer printed, the fix is correct. Continue with the remaining lines, and return to the probe for an end-to-end measurement only when all of them are gone.

*If the pair diff is also unchanged:* There are two explanations. Your test slice may never have exercised the code path you changed, in which case the slice should be extended rather than the claim of success. Otherwise the diagnosis was wrong, and the edit comes from somewhere else.